**Negative controls with and without a fold for a PD-L1 screen**

To test a PD-L1 binder screen against sequences expected not to bind, the binder-gauntlet sample (anthropics/life-sciences) includes a negative control with no fold and another that is folded but unrelated to the target. The unfolded one is produced during the session by shuffling the PD-1 sequence from the 4ZQK chain, so its composition matches PD-1. The folded, unrelated one is taken from PDB entry 1BRS, and the protein is barstar.